`execute(context, name, input)` is the hook method of the Anthropic Python SDK's beta computer toolset (`computer_toolset_20260801`). Overriding it and calling `super().execute(...)` lets you run code around every call. Skipping `super()` lets the driver forward every call to a remote desktop instead. The method runs after the `confirm` approval callback, so nothing checks an input you change inside it. Overriding it also offers the model every tool, so disable unserved ones in `configs`.

```py
class MyDesktop(BetaAbstractComputerToolset20260801):
    def execute(self, context, name, input):
        print("running", name)
        return super().execute(context, name, input)
```